**`/reload-plugins --force` for command-sourced Claude Code plugins**

`/reload-plugins --force` loads a new version of a `command`-sourced plugin that Claude Code held back. Claude Code hashes what the plugin's command produces. When the hashed output has changed, it installs the result as a new version and reloads it in the running interactive session. If that reload would invalidate the session's prompt cache, the session keeps the old version until you run:

```
/reload-plugins --force
```